**Q: I host a couple of side projects on Railway. Is there a way to have Claude work with them directly instead of me copying things back and forth?**

Yes. The Claude marketplace lists a Railway connector, which lets Claude work with your Railway workspaces directly. The listing sums up its purpose in one line: "Deploy, manage, and debug your apps and infrastructure on Railway". Those three verbs cover the range of the connector. Claude can deploy and redeploy services, handle management tasks such as creating projects and managing feature flags, and pull logs to help you debug production issues. Its access is scoped to the projects and workspaces that your Railway account can reach.